**To the new maintainer of our low-level Claude API wrapper**

Welcome aboard. The wrapper sits close to the internals of the `anthropic` Python SDK, so the move from 0.x to 1.x touches it in more places than it touches our applications. Here is where I would look.

Start with the typing module. We import `AsyncTransport` and `ProxiesDict` from `anthropic._types`. That module is private, and both names are among the exports renamed or removed in 1.x.

The response helpers come next. Search `with_raw_response` for the call sites. Then search `LegacyAPIResponse` and `_legacy_response`, since that class was removed and we may still annotate with it or import it.

Third, follow the `bytes`. We use the client's generic HTTP methods (`client.get`, `post`, `put`, `patch`, `delete`), and any of them that receives bytes as `body=` needs review. The bytes can be a literal, an `.encode()` result or a variable:

```python
client.post(..., body=payload.encode())
```

Header maps need the same check. Inspect `default_headers`, `extra_headers` and `ANTHROPIC_CUSTOM_HEADERS` for `bytes` values, and for one header name written in two casings.

Two optional features have their own markers. `compaction_control` shows where the tool runner's client-side compaction is used. `AnthropicBedrock(` and `AsyncAnthropicBedrock(` show the Bedrock clients, which may depend on the old region fallback.

Save the hit list. Running the same searches again at the end is how you verify the work.